`DISABLE_TELEMETRY` in Claude Code managed settings affects the organization's analytics dashboard. Once telemetry is off, Claude Code no longer sends the usage data that feeds that dashboard. The effect applies to the developers the policy reaches, meaning those whose sessions receive the managed settings that the organization deploys. An administrator who relies on the dashboard should expect to lose this data for those developers after delivering:

```json
{
  "env": {
    "DISABLE_TELEMETRY": "1"
  }
}
```